A media planner at an agency is launching a campaign for a beverage client. The client wants to see what fees it is paying and wants a study of the campaign's effect on its brand. The planner also expects to adjust the buy once it is running.

With a PubMatic Buyer or Activate Advertiser account, she can use the PubMatic MCP connector for Claude for this work. The connector offers those account types advertiser fee transparency, which addresses the client's first request. It also offers campaign and media-buy management: creating, updating, and monitoring Activate media buys, and setting up brand lift studies. She connects her PubMatic account and describes each task in natural language. Because available tools depend on account type, she has to authenticate with an account that is entitled to them.